**Agent (Claude API)**

An agent built on the Claude API is an autonomous version of Claude. It runs both sides of the messaging loop, so no human sits in the middle to supply the next turn. After receiving a task, the agent picks a tool and executes code, and it does this in a loop until Claude decides that the task is done. The short definition is Claude in a loop with four beats: observe, decide, act, repeat.